`anthropic-user-profile-id` is a Claude API request header that attributes a request to the entity a user profile represents. Its value is the profile's `id`, which has the form `uprof_...`. Messages, Message Batches and token counting requests can send it. A user profile is a record of an entity that a platform serves, such as an end-user of its product.

```
anthropic-user-profile-id: uprof_011CZkZCu8hGbp5mYRQgUmz9
```